**I want Claude to kick off a manual test run in TestDino. Is testdino-manual-tests the skill for that?**

No. The testdino-manual-tests skill, which belongs to the TestDino plugin in the anthropics/claude-plugins-community GitHub repository, is meant for users who want to create, update, or browse manual QA test cases and suites. It deals with the cases and the suites that hold them. Manual execution runs are a separate workflow, and the skill's own boundary says those should go through TestDino's manual-run tools. Its description makes the same point: "manual QA test cases and suites in TestDino — not execution runs." Asking to edit a case or add a suite fits this skill, while starting a run does not.